On Google Cloud, a newsroom developer is designing a fact-checking agent. Some steps just fetch a date, and others weigh conflicting accounts, so the amount of reasoning should change from step to step. She plans to build it with Managed Agents and must choose between Google Cloud's two Claude offerings.

Adaptive thinking suits such agent work, because Claude decides anew on every request whether to think. The two offerings differ in where it is listed. Claude Models on Google Cloud (Anthropic managed) lists it for both the Messages API and Managed Agents, where it is always on. Claude Models on Google Cloud (Google managed) lists it only for the Messages API.

A Managed Agents design points to the Anthropic-managed offering. On the Google-managed one, she would call the Messages API with `thinking` set to `{"type": "adaptive"}`.